**We have tens of thousands of existing accounts to turn into Claude API user profiles next month. What should we arrange first?** *Engineering wants to run one big script over the weekend.*

Talk to your Anthropic account team before the script runs. There is no ceiling on how many user profiles (one per end customer) an organization can hold, but the rate at which you create them is limited. The account team can raise that limit for a bulk registration of an existing customer base.

If the script creates profiles faster than the limit allows, the Claude API answers with a `429` error that carries a `retry-after` header. Have the script save each returned `uprof_` ID as it goes, because `POST /v1/user_profiles` creates a new profile on every call.